Entries in `allowed_hosts` (`allowedHosts` in Java and PHP, `AllowedHosts` in C# and Go) decide which hosts sandbox code can contact in a `limited` Claude Managed Agents (beta) cloud environment. Two rules guide the choice:

* Include a host only if you operate it or trust it.
* Stay away from `*.` wildcards and from shared-hosting domains on which anyone can publish content.

An exact name such as `help.example.com`, for a help center you run, satisfies both rules.